`requires_action` is the `stop_reason` value that a Claude Managed Agents session reports when the next move belongs to the client. In that state the session accepts only settle events, so the usual freedom to queue messages does not apply, and a `user.message` sent to it is answered with a 400. Sessions that have async tools are the exception: for them, a `user.message` at `requires_action` is not a 400. Client code that forwards user input should therefore read `stop_reason` before sending, unless the session is known to have async tools.